**A build job that should never have reached Claude**

A ski resort's snow-report writer runs on ECS and signs in to the Claude API without a stored key. One morning the developer finds that an unrelated build job in the same AWS account can sign in too.

The writer uses Workload Identity Federation (WIF), which exchanges an AWS-signed OIDC identity token for an Anthropic token. A federation rule's `match` block decides which identity tokens qualify, and this rule contained:

```json
"subject_prefix": "arn:aws:iam::123456789012:role/*"
```

That value matches every IAM role in the account. Any principal that can assume any of those roles can obtain a federated Anthropic token, and the build job's role is one of them. The repair is to lock the `match` block to the narrowest scope that fits the workload, which here means the one role that the snow-report task runs as.